**One course-design method, two kinds of integration**

An online learning company has a quiz generator that calls the Messages API and a newer course builder on Managed Agents, both using `claude-sonnet-5-6`. A developer wants both to follow the company's packaged lesson-design method and plans to copy the configuration from one to the other.

A straight copy is the wrong plan, because Agent Skills, the modular packages of instructions, metadata and resources that extend Claude, are attached differently in each product.

- **Messages API:** each Skill's `type` and `skill_id` go in `container.skills`, and the request includes the code execution tool, whose container the Skills run in.
- **Managed Agents:** skills go in the agent's `skills` array, or they are loaded from a GitHub repository mounted on the session.

The quiz generator uses the first form. The course builder can take either Managed Agents option, depending on where the method is kept.